Before approving agent access, a reviewer at a job board asks the developer for a simple list: of the fields in each incoming agent token, which were filled in by Anthropic, which by the employer running the agent, and which by the job board itself?

The token is a workload authorization grant, the short-lived JWT that Claude Managed Agents presents to an authorization server (beta, available by request). Its claims have three origins:

- **Anthropic** sets `iss`, `sub`, `iat`, `nbf`, `exp`, `jti`, `tenant`, `workspace`, `agent_id` and `platform`.
- **The customer**, meaning the organization that runs the agents, sets `nickname`, `scope` and `aud_tenant`.
- **The authorization server's own metadata** supplies `aud`.

The checks treat customer-set values accordingly: `nickname` is not used for authorization, and an account named in `aud_tenant` must belong to the customer that `iss` identifies.